Anthropic's customer-escalation skill, part of the customer-support plugin in anthropics/knowledge-work-plugins, lists four situations in which it should be used. The first is a bug that needs engineering attention beyond normal support. The second is several customers reporting the same issue. The third is a customer threatening to churn, meaning to leave. The fourth is an issue that has sat unresolved past its SLA (service-level agreement).